A contracts manager at a software reseller keeps rewriting her approval messages from scratch and forgets a different piece each time. The escalation-flagger skill in Anthropic's commercial-legal plugin (claude-for-legal) gives Claude a fixed template for these messages. It opens with a header:

```markdown
**Escalating to:** [name]
**Via:** [Slack #channel / email / meeting — per `~/.claude/plugins/config/claude-for-legal/commercial-legal/CLAUDE.md`]
**Urgency:** [deadline if there is one]
```

The body starts with one sentence of deal context. A plain-English paragraph follows, covering what the counterparty wants, why it is outside the standard and what the risk actually is. Next come an exact quote from the contract, a quote from the playbook, the options, and a brief recommendation. The message ends with a decision-by date, if there is a deadline, and a link to the full review memo.